Redeploying a Claude apps gateway with an edited policy does not update most Claude Desktop settings right away. A running app looks for changes on a 10-minute interval by default and can adopt a few settings live, while the majority take effect only on the next launch. An app that was closed gets the new policy as soon as it is started, since startup is when Claude Desktop fetches the gateway's bootstrap response, which carries its configuration.